A market researcher has a multi-step process in her head for turning interview notes into a report, but no files yet. She would rather answer questions than work out a project layout from nothing.

In the Vouch plugin, vouch-init handles this starting point. It scaffolds a new vouch pipeline project interview-style, which suits someone who wants the setup drawn out through questions. It produces up to four things:

- `pipeline.md`, which describes the stages
- `budget.json`, an optional wallet
- `checklist.md`, an optional witness template
- an initial state file

The stage descriptions matter later, because the vouch-stage subagent reads them from `pipeline.md` when it executes a stage. The wallet and the witness template are optional, so she can leave them out of the project. A markdown checklist is what vouch-witness evaluates a document against.